**Q: Need a sample SCIM PATCH body to set a user's department and cost center so they show up in Claude smart reports. New format?**

No new format. User creation and updates for Claude Enterprise keep their existing structure, with the two new attributes added. This PATCH request sets the department to "Finance" and the cost center to "CC-1234":

```
{
  "schemas": ["urn:ietf:params:scim:api:messages:2.0:PatchOp"],
  "Operations": [
    { "op": "replace", "path": "urn:ietf:params:scim:schemas:extension:enterprise:2.0:User:department", "value": "Finance" },
    { "op": "replace", "path": "urn:ietf:params:scim:schemas:extension:enterprise:2.0:User:costCenter", "value": "CC-1234" }
  ]
}
```

Each operation is a `replace` on a SCIM enterprise extension path. Whatever you put in `value` is what the smart reports filter displays, so use a readable name unless you want a code to appear. Once values are flowing, they become filter options when you create a new report.